The trajectory viewer of the computer-use-best-practices demo, in Anthropic's claude-quickstarts repository, shows what the model was told and what it saw during a run. It is launched with Streamlit:

```bash
python -m streamlit run dev_ui/trajectory_viewer/app.py
```

The user picks a run in the sidebar, can expand the System prompt section to see exactly what the model was told, and scrolls through the turns to see each screenshot inline. The demo's `first-run` skill directs new users to choose the newest run.